Lena's director asks a simple question: how many different outside add-ons do our Claude Code users run? A number is enough. But in Lena's telemetry every outside plugin has the same name, `"third-party"`, so counting unique names returns one.

Claude Code provides `plugin_id_hash` for this count. It is an attribute of `claude_code.plugin_loaded`, the OpenTelemetry event logged once per enabled plugin at session start. The value is a deterministic hash of the plugin's name and its marketplace, so the same name and marketplace produce the same hash. Claude Code sends it only to the exporter that the organization configures.

Lena filters `plugin_loaded` events to those whose `plugin.name` is `"third-party"` and counts the distinct values of `plugin_id_hash`. She gets the number of third-party plugins loaded across the fleet without recording their names or setting `OTEL_LOG_TOOL_DETAILS=1`.